**Reading a parent channel's identifier in Terraform**

A parent channel's identifier, in Anthropic's Terraform data source for Claude Tag Slack workspaces, is a read-only String prefixed `slch_`. The field name does not mention the parent: it is `slack_channel_id`, the same name used under the `slack_channel` member, so the enclosing member shows which channel is meant. For the parent, that member is `slack_parent_channel`, found under both `sources.model` and `sources.reply_mode` in `anthropic_beta_claude_tag_slack_workspace`. The `sources` attribute reports the settings level behind each setting, and the provider is in public beta.

```
data.anthropic_beta_claude_tag_slack_workspace.example.sources.model.slack_parent_channel.slack_channel_id
data.anthropic_beta_claude_tag_slack_workspace.example.sources.reply_mode.slack_parent_channel.slack_channel_id
```